The head of AI at a brokerage wants a way to test whether a model can do an adviser's real work before putting it into production. Nevis, an AI platform for wealth management, built its own tests. It developed a targeted set of synthetic evaluation datasets that closely approximate financial advisers' day-to-day tasks and processes. Philipp Burda, Nevis's CPO, said the work its AI agents perform "requires a combination of strong logical reasoning capabilities and deep finance domain expertise." He said Anthropic's models excel at both, and that they outperformed other models on Nevis's internal, tailor-made evaluations. Nevis selected Claude Opus 4.5 and Claude Haiku 4.5, and Burda said the company uses Claude models in its production agentic pipelines and is very satisfied with the quality of work they deliver.